**Does cma-server reach Azure Key Vault the way it reaches Foundry, or is there something new to set up?**

Authentication is the same: a self-hosted Claude Managed Agents server uses Microsoft Entra ID for Azure Key Vault, as it does for Microsoft Foundry. The permission is the new part.

1. Replace `SUBSCRIPTION_ID` in the archive's `iam/azure-key-vault-role.json`.
2. Create a custom role from that file.
3. Assign the role, on the key vault, to the identity that the server runs as.

Because an Azure role spans a whole key vault, use one that belongs to this deployment alone and has Azure role-based access control. Before you rely on it, run `cma-server validate-store` against that key vault. The command creates, reads, and deletes a test secret without starting the server.